**Q: I skimmed the AWS Data Analytics plugin page in the Claude marketplace and came away thinking it only deals with S3 Tables, Glue and Athena. We run Redshift and MSK too, so it's not for us, right?**

That impression is too narrow. Those three services make up the one-line summary, but the full marketplace listing for AWS Data Analytics names ten: S3 Tables, AWS Glue, Athena, Amazon Redshift, Amazon OpenSearch Service, Amazon MSK, Amazon Managed Service for Apache Flink, Amazon MWAA, Amazon SageMaker Catalog, and Amazon EMR. Both Redshift and MSK are among them. According to the listing, the plugin covers six kinds of workflow with these services: data lake, analytics, search, streaming, ETL (extract, transform, load), and orchestration.